An engineer maintains a warehouse-inventory agent on Claude Opus 4.6 that calls stock-lookup tools during long conversations. She has added a feature flag that returns the agent to its older setup, where reasoning had a fixed token allowance, and she needs to decide at what moment the flag should take effect.

The right moment is between turns. Her current setup is adaptive thinking, `thinking={"type": "adaptive"}` in the Anthropic Python SDK, where Claude thinks when the request calls for it. The older one is extended thinking, `thinking={"type": "enabled", "budget_tokens": 10000}`, where Claude thinks at the start of each assistant turn. On Claude Opus 4.6 and Claude Sonnet 4.6, a rollback restores `budget_tokens` after one turn has finished and before the next begins. Her code should therefore read the flag at that boundary. The first request carrying the restored budget will miss the prompt cache.